**Validated assessment data rather than stereotypes**

Advice about colleagues that rests on validated assessment data, and not on stereotypes, is what one Claude marketplace integration says it delivers. The word "validated" is the maker's own description of the data, which comes from personality and strengths assessments that a user's team has completed. The integration making this claim is Cloverleaf, which brings personality insights and coaching into Claude.